Two Haiku, four Sonnet, six Opus and three Fable models can take part when one Claude model asks another for a plan mid-task on Claude Platform on AWS. By version, they are Claude Haiku 4.5 and 5.5, Claude Sonnet 4.6, 5, 5.5 and 5.6, Claude Opus 4.6, 4.7, 4.8, 5, 5.5 and 5.6, and Claude Fable 5, 5.1 and 5.2. That total of 15 holds whether the developer calls the Messages API or runs Managed Agents sessions. The feature is the advisor, and it has beta status on both APIs there.